**I log lots of Claude API responses to one place. How can I tell that a given JSON object is the confirmation for a deleted session resource?**

Look at its `type` field. When you delete a resource from a Managed Agents session with the beta endpoint `DELETE /v1/sessions/{session_id}/resources/{resource_id}`, the response is a `BetaManagedAgentsDeleteSessionResource` object, and its `type` is always the literal string `"session_resource_deleted"`:

```json
{
  "id": "sesrsc_011CZkZBJq5dWxk9fVLNcPht",
  "session_resource_id": "sesrsc_011CZkZBJq5dWxk9fVLNcPht",
  "type": "session_resource_deleted"
}
```

Because that value never varies for this object, an exact string comparison works. After matching it, take the deleted resource's ID from `session_resource_id`.